**A tool-less second reading of a Claude Code conversation**

Reading files, running commands and altering Claude's work are all impossible for the reviewer that produces Claude Code's "Heads up" notes, because it is given no tools. What it does is go back over the conversation occasionally during a longer task, through its own request to the session's model. This reviewer is the side agent of "You should know", an opt-in built-in mod that requires Claude Code v2.1.287 or later.